A piano teacher's son is writing her a Python helper that reads parents' messages and notes who wants a trial lesson. His draft slices the reply between the first `{` and the last `}` and hopes for the best.

Claude structured outputs remove the slicing. He sends a JSON schema through `output_config`, the response follows it, and the JSON sits in the text content block, ready for `json.loads()`:

```python
import json
import anthropic

schema = {
    "type": "object",
    "properties": {"name": {"type": "string"}, "trial_requested": {"type": "boolean"}},
    "required": ["name", "trial_requested"],
    "additionalProperties": False,
}
response = anthropic.Anthropic().messages.create(
    model="claude-opus-5-6",
    max_tokens=1024,
    messages=[{"role": "user", "content": "Extract: Mia Ortiz would like a trial lesson."}],
    output_config={"format": {"type": "json_schema", "schema": schema}},
)
contact = json.loads(next(block.text for block in response.content if block.type == "text"))
```

The `next(...)` expression picks the first block of type `text`. `contact` is then an ordinary dict, with JSON `true` read as Python `True`.